**Q: What does `/design` do in Claude Code? Any version requirement?**

You run `/design` with a brief that names what you want drawn. Claude drafts the design as artboards on one canvas and publishes that canvas as a Claude Design artifact on claude.ai:

```text
/design a settings screen for a mobile banking app
```

The command requires Claude Code v2.1.265 or later. Because it starts the Claude Design artifact template, the usual template conditions apply as well. Artifacts must be available in the session, Team and Enterprise plans need the template turned on for the organization, and Enterprise plans with custom roles need a role that includes the template.